`--transform-error` reshapes the body of a Claude API error in the `ant` CLI, but the request line with method, URL and status is still printed ahead of it. Here no agent has the given ID:

```bash
ant beta:agents retrieve --agent-id agent_011CZZVDfwpymJkThABEftc3 \
  --transform-error error.message --raw-output
```

```text
GET "https://api.anthropic.com/v1/agents/agent_011CZZVDfwpymJkThABEftc3": 404 Not Found
Agent not found.
```

Only the second line is the extracted `error.message` value, shown without quotes because of `--raw-output`. Both lines go to stderr.